**How much did Opus matter to Mutiny's launch, in the CEO's view?**

Jaleh Rezaei, CEO and Co-founder of Mutiny, regarded the upgrade to Claude Opus as an inflection point for the company, which generates branded sales assets with AI agents. Her words in Anthropic's customer case study were: "Once we put in Opus, the product worked. It enabled us to have a public launch." By her account, then, the move to Opus was what got the product working and what made a public release possible.